**Harness changes that can shift Claude's output quality**

Moving a file out of `system` or cutting back reminders alters what Claude is told or trusts. Swapping in a different compaction scheme, or deciding to drop thinking at a boundary, also fails to preserve behavior. These three categories call for an eval of the application's model calls. They are the exceptions among preserved-thinking fixes, which keep replayed `thinking` blocks valid on models like Claude Opus 5.5. The remaining fixes affect only how history is carried, so behavior is preserved by construction.